**How to present a Claude eval's inputs for review in markdown**

Before an eval of a Claude-powered app is run, the app's owner should see every proposed input in full. A summary does not serve. The default vehicle is a markdown file in two parts.

1. Start with a table with columns for `id`, `tags`, `expected`, and the path of any attached file.
2. Follow it with one section per case, holding the input text in a fenced block.
3. Make each fence longer than the longest run of backticks in that case's text. Otherwise a line of backticks inside the case could end the block early.

This Python helper handles the third step:

```python
import re

def fenced(text):
    longest = max((len(run) for run in re.findall(r"`+", text)), default=0)
    fence = "`" * max(3, longest + 1)
    return f"{fence}\n{text}\n{fence}"
```

The markdown file is only a default. If the reviewer already reads prompts and transcripts in a particular viewer, notebook or markdown convention, put the inputs there, because the goal is that they get read.

Then ask three things: whether the inputs represent what the app really sees, whether obvious cases are missing, and whether any included cases do not matter. Wait for a yes. An answer of "mostly, but..." means fixing the objection and showing the set again. This sign-off is what gives the final score its credibility; without it the eval runs and nobody acts on it.

When the inputs were drawn from production data, use the same review to confirm that the owner is comfortable having this exact set stored in the repository.